**Pre-approving a unit converter tool (Claude Agent SDK, Python and TypeScript)**

To approve a custom tool ahead of time, add it to the allowed tools list in the options given to `query`. Take a tool named `convert_units` whose in-process MCP server is registered under the name `converter`. The entry to list includes both of those names, joined by double underscores after an `mcp` prefix: `mcp__converter__convert_units`.

Python, as an argument to `ClaudeAgentOptions`:

```python
allowed_tools=["mcp__converter__convert_units"]
```

TypeScript, as a property of `options`:

```typescript
allowedTools: ["mcp__converter__convert_units"]
```